The connector set for a legal Claude pilot, according to Anthropic's legal adoption roadmap, usually starts with the Microsoft 365 connector, which gives access to Outlook, Teams, SharePoint and OneDrive. To that the team adds one or two systems it relies on most. Common starting points are iManage or NetDocuments for matter files, Thomson Reuters for research, and Ironclad or DocuSign for contracts. Firms can install these a la carte as MCP (Model Context Protocol) connectors, or access them inside one of Anthropic's legal plugins.